**`/work/{work_id}` shows up under two different permissions for environments. Typo? I'm on Claude Models on Google Cloud (Anthropic managed).**

It isn't a typo: the HTTP method differs. GET reads a work item and needs `environments.get`, while POST updates it and needs `environments.processWork`. Here is the full split of Google Cloud IAM permissions for work routes under `/v1/environments/{environment_id}`:

```
environments.get
  GET  /work
  GET  /work/stats
  GET  /work/{work_id}

environments.processWork
  GET  /work/poll
  POST /work/{work_id}
  POST /work/{work_id}/ack
  POST /work/{work_id}/heartbeat
  POST /work/{work_id}/stop
```

Watch `/work/poll`, a GET route that still needs `environments.processWork`. That permission is separate from `environments.update` and belongs only to `roles/claude.admin` and `roles/claude.user`. `environments.get` is also in `roles/claude.viewer`.